**Q: If I give one Slack channel its own instructions for Claude, do I have to repeat the workspace's text there so it isn't lost? And since the workspace has Claude off, I guess the channel is stuck off?**

Neither assumption holds in Claude Tag, the feature where Claude answers mentions in Slack. Instructions accumulate: what you store on the channel is added to what the workspace has, so there's nothing to copy over.

The on/off setting works by a different rule. A channel is able to turn Claude on while its workspace continues to keep Claude off, which means a workspace-level "off" doesn't lock the channel. You can manage both kinds of setting with the Claude Tag API, which is in beta for Claude Enterprise organizations.